Nobody at a paper-packaging company has been assigned to look at flagged activity from its procurement assistant, because the project lead assumes that Anthropic's staff handle it.

That assumption fails with Enterprise Frontier Safeguards (EFS), in beta on Claude Models on Google Cloud (Anthropic managed). Saving or creating the workspace with the company's bucket makes the Claude Console turn off Anthropic Human Review, and under EFS it is always off. After the change takes effect, the small, specialized team at Anthropic stops reviewing that workspace's new prompts and responses.

The work moves to the customer: Anthropic sends Safety Cases, and the company's own reviewers go through them. The team has 7 days to respond, counted from the moment Anthropic sends the Safety Case. The lead should therefore name reviewers and set up monitoring of the bucket.